Chip verification jobs are slow, and a hardware startup's agent goes silent for the length of each one. The team runs on Claude Models on Google Cloud (Google managed) and wonders whether fixing the silence would narrow its choice of model compared with the Claude API.

It would not. Async tools on the Messages API let the application report a call as still running and send its result later, and four platforms share one model list for them: the Claude API, Claude Models on Google Cloud (Anthropic managed), Claude Models on Google Cloud (Google managed), and Microsoft Foundry (hosted on Anthropic).

That list has 14 models: Claude Fable 5.2, 5.1, and 5; Claude Mythos 5.2, 5.1, and 5; Claude Opus 5.6, 5.5, 5, and 4.8; Claude Sonnet 5.6, 5.5, and 5; and Claude Haiku 5.5. The team can pick any of them without leaving Google Cloud.